# Questions on Governing Continuous Evals for Claude Code

Continuous evals are prompts with checks that CI runs against Claude Code's configuration: CLAUDE.md, skills, and hooks. These answers follow Claude Academy's AI-native SDLC playbook.

**What stops a harmful configuration change from merging?**
Configuration changes are gated on eval results. The pass-rate threshold is enforced as a merge check, so a skill edit that lowers the pass rate gets reviewed before it merges. This gives QA a gate that keeps up with agent output.

**Who signs off?**
Approval belongs to the team that owns the configuration change.

**What record is kept?**
Runs are logged, which lets results be compared over time.

**What happens after a production incident?**
The incident gets its own eval. Writing it is the job of the team that owned the incident, and the eval stays in the suite afterward as a regression test.

**Is the suite ever finished?**
No, it is a live suite. Cases lose their power to discriminate as models get better, so ongoing monitoring has to supply new ones.

**Which numbers give an early signal?**
There are two leading indicators. The first is the eval pass rate tracked over time, which the suite reports on every run. A normal nightly run prints output such as this:

```text
PASS portal-stays-off-claims-core (4/4 checks)
PASS status-no-pii-in-logs (5/5 checks)
0 eval(s) failed
```

The second is how long it takes for a production incident to turn into a permanent eval.

**Which number shows the outcome afterward?**
The lagging indicator sets regressions caught in CI against regressions found in production. It is derived from the incident tracker.